Before trying an assistant-style agent exercise, Hana, a freelance consultant who scripts her own tools, set aside an afternoon to make up fake meetings and company memos for it to read. That work is unnecessary for the Chief of Staff breakout in Anthropic's agent-sdk-workshop repository, because the exercise runs on mock data that it already includes.

The data comes in three kinds. The calendar covers the next few days of meetings, with context-rich notes. The documents include board pre-read questions, a Q1 priorities draft and account notes for an upcoming customer call. The knowledge base holds the executive's communication preferences, board protocol and email templates. All of it supports the scenario of a startup CEO with a board meeting tomorrow, so Hana can run `./workshop breakout chief-of-staff` from the repo root and spend her afternoon on the agent itself.